**Q: Claude wants me to verify my age, but my passport is in a drawer at home and I'm out all day. Can I start without any documents?**

Yes, if facial age estimation is among the options offered to you. With this method you take a selfie, and the technology of the verification provider (Yoti or Persona, the third parties Anthropic uses for Claude) estimates your age from it. You don't need an ID document to begin. Be aware that the selfie may not finish the job: you may be asked for an ID if more information is needed. The methods available for Claude's age check may vary.